An agent that captures the screen after each action pays for those captures: images returned to Claude in tool results, whether full screenshots or zoom images, are charged as image input. Text returned to Claude uses tokens too, from page text and accessibility trees to console or network entries and tool execution results. All of this comes on top of the fixed overhead of declaring `computer_toolset_20260801` for computer use or `browser_toolset_20260801` for browser use.